A recipe site's content agent stops at a 50-cent limit. The developer's top-up script adds one cent to the old limit to nudge it along, and the update keeps coming back with a 400 error.

On Claude Managed Agents (beta), a new session budget must be strictly greater than the consumed list cost, the session's usage priced at public list rates. When a session pauses, that cost usually lies a fraction beyond the old cap: a session capped at `"50"` cents can pause at `"53"`, so `"51"` is too low.

The script should start from the session's reported `usage.list_cost` and ignore the old `max_list_cost`. It should also go a cent or more above that figure, because the reported number is rounded and may fall slightly short of the exact cost that the check uses. With `"53"` reported, the new amount should be `"54"` or higher.